**What counts as success for Devin in practice? My guess is the customer just wants a merged pull request.**

That guess matches how Cognition CEO Scott Wu described it. In Cognition's Q&A with Anthropic, he said real-world success for Devin, the company's AI software engineer, runs in three steps: a well-scoped ticket comes in, the agent ships it, and the PR (pull request) gets merged. He added, "That's the bar our customers hold us to." His definition starts from a ticket that is well scoped, and it ends only when the PR is merged.